A sales-operations developer has an agent that updates records in an outside service requiring a login. To get it working, she typed the access token into the agent's instructions, and now she rewrites those instructions whenever the token changes.

Managed Agents in the Claude API (beta) has vaults, which hold stored credentials. When she creates a session with `POST /v1/sessions`, the optional `vault_ids` parameter, an array of strings, lists the vaults whose credentials the agent can use during that session.

```json
{
  "agent": "AGENT_ID",
  "environment_id": "ENVIRONMENT_ID",
  "vault_ids": ["VAULT_ID"]
}
```

The request carries the vault's ID and not the token itself, so the instructions can go back to describing the job. Because `vault_ids` is an array, she can name several vaults if the task touches more than one service.